`GetaClinicalNote` and `UpdateClinicalNote` are the two Zoom Healthcare API operations that share the path template `/clinical_notes/notes/{noteId}`. The first gets a single clinical note and the second updates one:

```
GET   /clinical_notes/notes/{noteId}   GetaClinicalNote
PATCH /clinical_notes/notes/{noteId}   UpdateClinicalNote
```

Both appear under the `clinicalnotes` tag in the healthcare reference of the Zoom plugin, a partner-built Claude plugin in Anthropic's knowledge-work-plugins repository.